**Q: I'm new in-house and assumed Anthropic's deal-team-summary skill writes one brief that goes to everybody on the deal. Is that how it works?**

No. The deal-team-summary skill in the corporate-legal plugin (anthropics/claude-for-legal) defines three default audience tiers, and findings rated red, yellow or green are filtered differently for each.

- **Board or exec sponsor:** gets the top 3-5 material issues, price/structure impact and decision items. Category detail, green findings and process are left out.
- **Deal lead:** gets all reds, all yellows, progress, decision items and next steps, without green finding detail.
- **Working team:** gets everything, meaning full findings, status by category and gaps, with nothing withheld.

These are defaults that follow the practice's `CLAUDE.md`. When the right tier isn't obvious, the skill tells Claude to ask.